**Q: Shortest way in Python to start a Claude Managed Agents session on whatever the newest agent config is?**

Pass the agent's ID as a plain string. With the Python SDK:

```python
session = client.beta.sessions.create(
    agent=agent.id,
    environment_id=environment_id,
)
```

Here `agent` is an agent you've already created, and `environment_id` identifies the environment, the template used to provision the container where tools execute. The method sits under the SDK's `beta` namespace.

The string shorthand resolves to the agent's latest version at session-creation time, so you don't need to look up a version number. If someone updates the agent between two calls, the second session gets the newer configuration. To hold the version fixed, use the object form with an explicit `version` instead.